Ingrid maintains firmware that has lived in Subversion for years. Before each isolated Claude Code session she runs a checkout by hand, since the default isolation uses `git worktree`.

A WorktreeCreate command hook replaces that git default with her own command:

```json
{
  "hooks": {
    "WorktreeCreate": [
      {
        "hooks": [
          {
            "type": "command",
            "command": "bash -c 'NAME=$(jq -r .name); DIR=\"$HOME/.claude/worktrees/$NAME\"; svn checkout https://svn.example.com/repo/trunk \"$DIR\" >&2 && echo \"$DIR\"'"
          }
        ]
      }
    ]
  }
}
```

The command pulls the worktree's `name` from the JSON on stdin and checks out a fresh SVN copy into a new directory under `$HOME/.claude/worktrees`. The `>&2` sends checkout output to stderr so it stays clear of the path. The closing `echo` prints the directory, which Claude Code reads as the worktree path. Ingrid only has to swap in her own repository URL.